**Shaped prompts for shorter Claude API responses**

A shaped prompt specifies the exact output format, ideally with an example, so Claude knows what a complete answer looks like. It shortens the visible response while `max_tokens` stays generous. In this Python SDK call, `MODEL` is your model string and `claim` is a dict describing an insurance claim.

```python
r = client.messages.create(
    model=MODEL,
    max_tokens=4096,
    messages=[{"role": "user", "content": (
        f"Claim {claim['id']}: {claim['summary']}\n\n"
        "Respond with exactly one line and nothing else:\n"
        "DECISION: <APPROVE|DENY|SUPERVISOR|FRAUD> | AMOUNT: $<n> | REASON: <≤20 words>\n"
        "Example — DECISION: APPROVE | AMOUNT: $3700 | REASON: covered collision, "
        "clean history, within authority."
    )}],
)
```